**We're planning our own rollout and I'm curious how Doctolib got Claude Code to all its developers. Big bang, or something more gradual? And how painful was setup?**

Doctolib began with a pilot of 30 engineers and then extended Claude Code to its whole development team, according to Anthropic's case study of the company. Setup is self-service: engineers onboard themselves in under five minutes, working from VS Code, JetBrains or the command line. Doctolib's platform team maintains a shared repository containing prompts, custom commands and subagents, and every engineer pulls that repository during setup.